**Provoking a failure on purpose to see the result**

Does a request to Claude Haiku 5.5 get rejected when the content before a thinking block has changed, or does it go through? Either can happen there, as on Claude Fable 5.1, Claude Opus 5.5, and Claude Sonnet 5.5. To find out on the Claude API, start from a conversation containing thinking from the model in question, then edit `system` or add one. Resend to that same model, include the beta header `thinking-binding-controls-2026-08-01`, and omit `prefix_mismatch_behavior`. The response shows which case this failure of the prefix check received.